**Q: Just curious how hands-on Anthropic was here. Did its team help Coinbase before the launch, or did Coinbase work out the prompts alone?**

Anthropic's team helped. Before releasing its conversational AI system, Coinbase held several collaborative sessions with Anthropic, according to Anthropic's case study. Coinbase guided Anthropic through its system architecture and shared the prompts used in its AI chain. Anthropic responded with feedback, best practices and tips for optimizing Claude prompts, and Coinbase incorporated that feedback into its implementation. Anthropic also shared examples of its own complex internal prompts, which inspired Coinbase to structure its instructions to Claude more effectively.